# Design Note: Nulls and Lossy Decoding in Anthropic Go SDK Parameter Types

Parameter types in the Anthropic Go SDK are the ones whose names contain `Param`, including `MessageNewParams` and `ToolUnionParam`. Their purpose is to describe requests going out to the Claude API. That one-way design affects any component that stores or forwards them.

## Producing a null in code

Sending JSON `null` is an explicit act. A field of type `param.Opt[T]`, the wrapper for most optional primitives, takes `param.Null[T]()`. A field that holds a struct `T` takes `param.NullStruct[T]()`. The function `param.IsNull` reports true in both cases. With illustrative names:

```go
p.Name = param.Null[string]()       // null in place of a string
p.Point = param.NullStruct[Point]() // null in place of a struct
param.IsNull(p.Point)               // true
```

## What decoding can discard

Marshaling these types works correctly, but the reverse trip is only partly supported. When JSON is unmarshaled into a parameter struct and marshaled again, these values can vanish with no error raised:

- explicit nulls, when the field isn't a `param.Opt[T]`
- keys for which the struct has no definition
- unrecognized variants of most unions

## Keeping the original JSON

`param.SetJSON`, available since SDK v1.20.0, attaches raw JSON to the value so that this loss is avoided. For a value that is itself a union (a struct with alternative variants), such as one `MessageParam` or one `ToolUnionParam`, it should be the only call:

```go
var msg anthropic.MessageParam
param.SetJSON(b, &msg) // b holds the raw JSON
```

Calling `UnmarshalJSON` first would be counterproductive here. Whenever it fills a variant, the SDK transmits that variant in preference to the raw JSON.